**Q: I assumed Claude reads every step file of the clinical-trial-protocol-skill up front so it can plan the whole protocol. Is that how it works?**

No, the skill tells Claude to do the opposite. In Anthropic's clinical-trial-protocol-skill, each workflow step is a separate subskill file, and the instruction is "Do NOT pre-read subskill files". A subskill is loaded on demand, only when its own step executes. The stated reason is that pre-reading all the subskills wastes context and memory, so each one should load only when it is actually needed during execution. The skill also notes that its workflow automatically handles resuming from existing waypoints, which are the JSON and markdown files it saves in the `waypoints/` directory as the work progresses.